An IT director at a logistics firm already manages the company's own encryption keys for its Claude setup. A colleague asks her whether Unified Claude can be used with those keys, or whether the two are incompatible.

A Claude changelog entry answers this. Its headline reads "Unified Claude now works with your own encryption keys," and the body states that Unified Claude now works with customer-managed encryption keys, abbreviated CMEK. The term means encryption keys that belong to the customer organization.

The announcement has a condition attached: it is for eligible organizations that have set up CMEK. So the director has two things to confirm before she replies. Her firm must be an eligible organization, and it must have CMEK set up. If both hold, she can tell her colleague that Unified Claude works with the firm's keys.